A Claude Managed Agents session may run at a different effort level than its agent specifies once the model has been overridden for that session. The agent's setting lives in its `model` object, which gets replaced whole, so the session falls back to the overriding model's default level. Keeping control of the level means stating it again, using one the model supports, since an unsupported level is rejected with status 400. The place for it is `effort` within the `model` object of `agent_with_overrides`.